**Q: We pay for some requests ourselves by setting `bill_to` to `self` in `billing_policy`. No customer is charged, so can those calls drop the beta header?**

Keep the header on them. For Linked billing, the Claude API beta where your app picks per request whether you or a linked customer pays, the header requirement depends on whether the `billing_policy` field is present, not on who ends up paying. Any request that sends `billing_policy` must include the beta header `user-profiles-billing-2026-10-01`.

A request that has no `billing_policy` field doesn't need that header. So the rule for your client code is simple: whenever the request body contains `billing_policy`, add `user-profiles-billing-2026-10-01`; when the field is absent, the Linked billing header is unnecessary.